**Does Claude cut me off once I hit the monthly cap on usage bundles?**

*I've bought the maximum in discounted bundles this month, and I may burn through them before it ends. Will my usage credits stop working?*

They won't stop. The monthly cap limits how much you can buy in discounted Claude usage bundles, meaning prepaid packs of usage credits. It is $2000 in value on Pro, Max, and Ultra plans and $3000 in value on Team plans. Past the cap you can still use usage credits. What changes is the price: any additional usage is billed at standard usage credit rates, with no discount applied.